**After clicking connect on a tunneled MCP connector in Claude Enterprise, the browser lands on a tunnel hostname and just hangs. Should we tell people to keep retrying?**

No. The browser was sent to a tunnel address that it can't load, so members need a sign-in URL that their browsers can reach. Decide which method Claude should use to find the OAuth endpoints, then put that method in place. If you go with a Tunnel OAuth configuration, enter the browser-reachable sign-in URL in its **Authorization endpoint** field. That field is the one for this symptom. A different problem, where sign-in finishes but the connector never connects, usually points to the token endpoint instead.